A PDF-processing Agent Skill could name pypdf, pdfplumber, PyMuPDF and pdf2image as candidates and leave the choice open, but that many choices makes the instructions confusing. Clearer instructions tell Claude to extract text with pdfplumber and add one exception: scanned PDFs that require OCR go to pdf2image with pytesseract. Several approaches belong in a Skill only when they are necessary. Naming one tool with a stated exception is the pattern of providing a default with an escape hatch.